The `anthropic_workspace_service_account` resource of the Anthropic Terraform provider (public beta) has three required arguments, all of type String. `service_account_id` is the tagged ID of the service account to add, `workspace_id` is the ID of the workspace, and `workspace_role` is the role to assign to the service account in that workspace.

```terraform
resource "anthropic_workspace_service_account" "example_workspace_service_account" {
  workspace_id       = anthropic_workspace.example_workspace.id
  service_account_id = "svac_01SDCCSbTxrXDpWc1phhtcfK"
  workspace_role     = "workspace_admin"
}
```